**Q: I've been using the ServiceNow SDK plugin for Claude for a bit. Am I right that its now-sdk skill treats a project as a fluent application based on a config file in the top-level folder?**

That's right. The description of the now-sdk skill, which comes with the ServiceNow SDK plugin in the Claude marketplace, says that a fluent application is identified by a `now.config.json` at the project root. Both the file name and the location are part of that description. The marker matters because the skill is meant to be used when a user prompts for edits within a fluent application. Separately, the description says to use the skill whenever the user mentions fluent, ServiceNow, or the now-sdk.